# Troubleshooting: a new listener stays silent

**Symptom.** You added a listener, a TypeScript script that reacts to email events, to the email-agent demo in Anthropic's claude-agent-sdk-demos repository, and the notification you expected never shows up.

**Check the exports.** The file must export both `config`, typed as `ListenerConfig`, and `handler`, an async function. Together they should match `ListenerModule`, which pairs `config: ListenerConfig` with `handler: (data: any, context: ListenerContext) => Promise<void>`. A function that is named differently or isn't exported does not meet that contract.

**Check the configuration.** Four fields are required: `id`, `name`, `enabled` and `event`. The `id` should be unique to this listener, `name` is the human-readable label, and `enabled` is the boolean that marks the listener as active, so confirm it is `true`. A missing `description` is not the cause, since that field is optional.

```typescript
export const config: ListenerConfig = {
  id: "unique_listener_id",
  name: "Human Readable Name",
  description: "What this listener does",
  enabled: true,
  event: "email_received"
};
```

**Check the event.** `event` must be one of the six `EventType` values: `email_received`, `email_sent`, `email_starred`, `email_archived`, `email_labeled` or `scheduled_time`. A listener set to `email_sent` responds when the user sends mail, so arriving mail won't trigger it. `scheduled_time` is time-based and runs on a cron schedule.

**Check the notify call.** A notification reaches the user through `context.notify(message, options?)`, so make sure the handler gets to that line:

```typescript
await context.notify("Notification message", { priority: "high" });
```

The optional `priority` in `NotifyOptions` is limited to `"low"`, `"normal"` and `"high"`, so a value such as `"urgent"` is outside the type.